**The plain-text fallback for a custom search tool**

A plain `text` block is the recommended return value when a custom search tool in the Claude API has nothing to deliver as `search_result` blocks. It describes the outcome, whether the search failed or matched nothing, and replaces raising an error. Claude, on any model including `claude-opus-5-6`, reads it, explains the empty result to the user, and the conversation continues. The block stands alone in the `tool_result`, because text cannot be mixed with search results there. With the Python SDK:

```python
from anthropic.types import TextBlockParam, ToolResultBlockParam

empty = ToolResultBlockParam(
    type="tool_result",
    tool_use_id="toolu_01A09q90qw90lq917835lq9",
    content=[TextBlockParam(type="text", text="No results found.")],
)
```